**"Add or change seats" on Claude Enterprise**

"Add or change seats" is the option used to purchase seats on a Claude Enterprise plan. The steps are:

1. Log in with an Owner or Primary Owner account.
2. Go to Organization settings > Organization and access.
3. Click "Manage" under Total seats.
4. Click "Add or change seats."
5. Enter the number of seats to add.
6. Review the changes and the prorated charge.
7. Click "Confirm & purchase" to finalize.